Losing a job at 57 and earning less afterward affects more than income, since taxes, the sequence of withdrawals and a plan's long-term success rate move with it. To see those ripple effects, a person can describe the event in a follow-up message in the conversation where Claude Opus 5.5 analyzed their finances. The model runs the whole analysis again and keeps the interactions among variables intact, without simplifying them away.